**Wrong key bytes from a URL-safe base64 decoder**

Signature mismatches on an AI security server, the HTTPS service that answers Inference hooks requests for Claude Enterprise organizations, often trace back to the decoder used on the secret. Most secrets include `+` or `/`, and URL-safe decoding turns any such secret into an incorrect HMAC key. Both the secret and the header signature are written in standard base64, so a standard decoder is required. In Python:

```python
key = base64.b64decode(secret.removeprefix("whsec_"), validate=True)
```

Only the part to the right of the prefix gets decoded, since the signing secret is whatever follows `whsec_`.